A "Command not found" message right after installing a Claude for Legal plugin means that Claude Code was not restarted. A newly installed plugin only becomes live once Claude Code has been closed and opened again, so the restart is a required part of the procedure in Anthropic's QUICKSTART.md. The step that comes before it is the install itself, which takes the form `/plugin install <plugin>@claude-for-legal`, such as `/plugin install privacy-legal@claude-for-legal` for the `privacy-legal` plugin.